A museum's lone IT person has a kiosk script in Python. Claude asked it for the time, his function returned 15:04:22, and now he is staring at his `messages` list, unsure how to add that value to the conversation.

The Claude API expects a new user message whose content is a list holding a tool result block, the structure that reports a function's outcome:

```python
tool_use = next(b for b in response.content if b.type == "tool_use")

messages.append({
    "role": "user",
    "content": [{
        "type": "tool_result",
        "tool_use_id": tool_use.id,
        "content": "15:04:22",
        "is_error": False
    }]
})
```

The role is `user`, even though the value came from code. `tool_use_id` copies the `id` of Claude's request, the inner `content` is the output as a string, and `is_error` is False because the call succeeded. He then sends the whole list in his next request.